`disabled_features` is a Claude Office add-in manifest key holding a comma-separated list of feature slugs that an admin wants locked for users. Slugs use the `<domain>.<action>` form. The ones currently enforced are `skills.authoring`, `thumbs`, `addin.access`, `file.upload`, `web_search`, `permission_mode.accept_all_edits` and `permission_mode.dangerously_always_allow`. Any slug the add-in does not recognize is ignored, which keeps the key forward-compatible.

```bash
disabled_features='skills.authoring'
```